Anthropic's full-detail prompt addition for Claude Opus 5.6, which tells the model to set no length target and never to shorten work by omitting points, is not meant to be added by default. Testing at Anthropic showed that it made legal work more complete. The same tests showed a price: responses to legal and research tasks grew 25–35 percent longer and became 15–25 percent more expensive. It belongs in the system prompt of applications that need more detail than they are getting.